How can a Claude Managed Agents environment be made read-only without stopping the sessions that already use it? Deleting is ruled out, since an environment can be deleted only once no session references it. The operation that fits leaves existing sessions running and takes just the environment's ID. In the Ruby SDK's beta API it is called `client.beta.environments.archive`.

```ruby
env = client.beta.environments.retrieve(environment.id)
client.beta.environments.archive(env.id) # read-only, existing sessions continue
```